Developers who need a token count while building on Claude can ask the platform for it rather than estimate the number themselves. Claude Platform provides an API dedicated to this job. Usage guidance and worked examples are available at `https://platform.claude.com/docs/en/build-with-claude/token-counting.md`, under the feature's name, the token counting API.